An interior-design service shows customers live progress while several agent threads source furniture options. To display what a run cost when it hit its spending cap, the developer listens on each child thread's stream. Nothing about usage ever arrives there, so he added an extra request after every pause.

That request is unnecessary on Claude Managed Agents. The `session.usage` event, which holds cumulative usage and `list_cost`, appears on the session stream and in the session's events list:

```
GET /v1/sessions/{id}/events/stream
GET /v1/sessions/{id}/events
```

Child threads' own streams do not carry it, which explains the silence. When a session pauses at its budget, the session stream delivers `session.thread_status_idle` for each thread as it pauses, then `session.usage`, then `session.status_idle` with `stop_reason: budget_reached`. A reader of the session stream already has the final cost of the work that hit the cap when the idle event comes in.